**Is effort pointless once a thinking budget is set on Claude Opus 4.5?**

*We run `claude-opus-4-5-20251101` with extended thinking. I was about to delete our effort setting, since I heard the budget overrides it.*

The budget doesn't override it. On Claude Opus 4.5 the two settings work together and do different jobs. Effort shapes the whole response. `budget_tokens`, the fixed thinking budget that extended thinking uses, sets how deep the thinking goes. Effort therefore still has a purpose in your requests, but if it's the thinking you want deeper or shallower, change the budget.

Be careful when you tune it: the budget value is part of the cached prompt, so altering `budget_tokens` in the middle of a conversation makes cached messages miss.